**Persisting task IDs in MCP Tasks**

A task ID (`taskId`) is the durable handle a Model Context Protocol server returns for long-running work under the MCP Tasks extension. A client that consumes tasks must store these IDs durably. With the ID saved, the client can resume polling through `tasks/get` after it crashes or restarts, using the same ID it originally received.